**Once we've used Anthropic's decision framework to pick an agent architecture, is that the design we should expect to keep in production?**

Often it won't be. Anthropic's Building Effective AI Agents guide says that its decision framework, the set of questions on control, problem complexity, resources and domain expertise that points a team toward a pattern, provides clear starting points. The guide adds that production systems often evolve into hybrid architectures, meaning designs that combine multiple patterns strategically. It gives two reasons to learn these combinations: understanding them prevents architectural dead ends, and it enables systematic scaling. So the framework's answer tells you where to begin, and the system may later mix several patterns.